Every account in an application should have a second login method besides Claude. The reason is that having signed up with a Claude account doesn't guarantee being able to use it again: certain people in Claude Enterprise organizations are unable to, whatever they did before. Developers should plan for this limit when adopting Sign in with Claude, a beta Claude Platform feature.